**Group membership and cost attribution by day**

When a Claude Enterprise organization filters cost by RBAC group, membership is judged on the UTC day of the usage: belonging to any one of the requested groups on that day is enough for a row to be included. Rows without any group attribution are always left out. Groups can be identified by a bare UUID or by a tagged ID beginning `rbac_group_`. In the Claude API's legacy Get Cost Over Time report, which requires a `read:analytics` API key, this filter is `rbac_group_ids[]`.

```
GET /v1/organizations/analytics/cost_report?starting_at=2026-03-01T00:00:00Z&rbac_group_ids[]=<group UUID>
```